Platforms built on the Claude API serve other parties: the people who use the platform's own product, or companies that buy Claude access from the platform as a reseller. The Claude API can hold a record for each such entity. That record is the `UserProfile` object, identified by an ID of the form `uprof_...` and returned when you call Get User Profile.